**Skipping steps 1 to 6 but not step 7**

An administrator normally follows seven steps to trust a self-hosted Claude Managed Agents deployment for workload authorization grants. For one authorization server, a dedicated guide replaces the first six and leaves only the handoff of details to the operator. That guide compensates for three absent checks: `typ`, `agent_id`, and `resource`. No other server may accept grants without every check. The server is the open-source Keycloak, and its guide is "Set up Keycloak for workload authorization grants".